Two sentences are all that the executive summary gets: one matter is what the feature is, the other is whether it is okay. The overall risk rating that follows, chosen from Low, Medium, High and Very high, is left to the reviewer. Both rules come from the fallback Privacy Impact Assessment template in pia-generation, a skill of Anthropic's privacy-legal plugin in the claude-for-legal GitHub repository.